Half-finished planting schedules are being emailed to members of a community garden. The service stops listening as soon as the agent's session looks inactive, and sometimes the agent was only waiting for the service to answer it.

A Claude Managed Agents session with status `idle` has not necessarily finished its turn. What decides is the `stop_reason` of the latest idle event. When a `session.status_idle` event has a `stop_reason.type` of `requires_action`, the client loop keeps going. Any other stop reason ends the loop, and so does `session.status_terminated`.

```ts
for await (const event of stream) {
  if (event.type === 'session.status_terminated') break
  if (
    event.type === 'session.status_idle' &&
    event.stop_reason.type !== 'requires_action'
  ) break
}
```

In this TypeScript loop, `stream` comes from `client.beta.sessions.events.stream(session.id)`. The garden service should send its email only once one of the two breaks has been reached.